**How does `workers_polling` know about a worker I wrote myself? And is a fresh random ID per request fine?**

It knows through a header, and the ID shouldn't change between polls. On Claude Models on Google Cloud (Anthropic managed), where you write your own worker for a self-hosted environment in Claude Managed Agents (beta), the connection check counts only workers that send `Anthropic-Worker-ID`. Assign each worker an ID that no other worker uses, and have it send that same value whenever it polls for work.

The check is to confirm that `workers_polling` is at least 1. In the Python SDK, the stats call looks like this, with `client` set up to use the platform's credentials:

```python
stats = client.beta.environments.work.stats(environment_id)
print(f"workers_polling={stats.workers_polling}")
```

A worker that omits the header isn't included in that number.